A developer wants her monitoring page to draw background work as a tree: which helper agent launched which job, what kind of helper each one is, and whether a notification belongs to a job's first run or a resumed one. Today she shows a flat list.

The TypeScript Claude Agent SDK supplied the pieces over two releases. Version 0.3.292 added `parent_task_id` to `task_started` events and `background_tasks_changed` entries, naming the subagent task that launched a task, which gives her the tree's branches. It also added `run_id` to background task events and `origin.runId` to task notifications, so a host can tell a resumed task's runs apart.

Version 0.3.293 then added an optional `subagent_type` to `background_tasks_changed` task entries. Her page can label each subagent's type from the entry itself, without pairing it with `task_started`.